`tar` meets the requirement that applies to any tool used for copying a session's `/workspace` files off a self-hosted Claude Managed Agents server: the tool must not follow symbolic links. It is an example rather than the only choice, and another tool qualifies if it also leaves links unfollowed. The copy can come from a running container or pod, or from the volume mounted read-only. Unpack the result in an empty folder.